**Timeline of one Zoom RTMS stream**

This is the life of a stream as coded in the manual WebSocket example from the RTMS skill of the Zoom plugin for Claude. RTMS is a Zoom protocol with a signaling WebSocket for control and a media WebSocket for data.

**Webhook arrives.** Zoom sends `meeting.rtms_started`, `webinar.rtms_started` or, for Video SDK, `session.rtms_started`. The handler replies 200 at once, ahead of all processing, which the example marks as critical.

**Stream is registered.** From `payload.object` come `rtms_stream_id` and `server_urls`. A stream ID already tracked as an active session is ignored, which prevents duplicate connections. A new one leads to a signaling connection at `server_urls`.

**Signaling handshake.** The client sends SIGNALING_HAND_SHAKE_REQ (`msg_type: 1`) with `protocol_version: 1`, `meeting_uuid` (also used for a Video SDK `session_id`), `rtms_stream_id`, a random `sequence`, `signature` and `media_type: 9`, meaning AUDIO (1) plus TRANSCRIPT (8).

**Media handshake.** A `msg_type` 2 reply with `status_code` 0 supplies `msg.media_server.server_urls.all`. The client connects there and sends DATA_HAND_SHAKE_REQ (`msg_type` 3).

**Ready signal.** Once DATA_HAND_SHAKE_RESP (`msg_type` 4) reports `status_code` 0, CLIENT_READY_ACK (`msg_type` 7) with `rtms_stream_id` goes out on the signaling socket rather than the media socket.

**Steady state.** Either socket can deliver KEEP_ALIVE_REQ (`msg_type` 12). The client answers on that same socket with KEEP_ALIVE_RESP (`msg_type` 13), repeating the request's `timestamp`.

**Shutdown.** After `meeting.rtms_stopped`, `webinar.rtms_stopped` or `session.rtms_stopped`, both sockets for the `rtms_stream_id` are closed and the stream is deleted from the connection and session maps. If signaling closes at some other point, the example does not reconnect; that logic is left to be added if needed.